**Which path to read for a given level: a guide to `sources` in the Anthropic Terraform provider**

The resource `anthropic_beta_claude_tag_slack_workspace`, part of the public beta Anthropic Terraform provider, describes a connected Slack workspace. Its `sources` attributes are read-only and state the settings level from which each setting comes. What can be read next depends on the level, and three cases show the range of shapes.

**If the level is `slack_default` or `default`, there is no identifier to look up.** Under `enabled` (whether Claude is on), `environment_id` (the environment for Claude's sessions) and `guest_policy` (Claude's behavior while a Slack guest is in a channel), `slack_default` lists no nested attributes. The `default` level under `environment_id` and `guest_policy` is equally bare. Identifiers belong to the channel and workspace levels.

**If the level is `slack_parent_channel`, read `slack_channel_id`.** The string holds the identifier of the parent channel and starts with `slch_`. Its name does not include the word "parent", so the paths for `enabled` and `environment_id` are:

```
sources.enabled.slack_parent_channel.slack_channel_id
sources.environment_id.slack_parent_channel.slack_channel_id
```

**If the level is `slack_grid_channel`, open `slack`.** No string sits directly on this level. Whether it appears beneath `enabled`, `environment_id` or `guest_policy`, its only attribute is the read-only `slack` block, where Slack's own identifiers for the channel under another workspace are kept. For the `enabled` setting, that block is at:

```
sources.enabled.slack_grid_channel.slack
```